Each custom tool call in Claude Managed Agents (beta, header `managed-agents-2026-04-01`) has only one result, so a tool can't send progress through the call while it runs. In a session with async tools, the client gives the agent an update by sending a message. The primary thread reads that message, and this holds even when a subagent made the call that the update describes.